**When the organization blocks fast mode in Slack**

An Owner has to allow fast mode before people in the organization can turn it on in Claude Tag. Until then, Claude answers the attempt with `Fast mode isn't turned on for this organization. An organization owner can turn it on.` A different block comes from compliance settings, and in that case work stays at standard speed; the reply reads `Fast mode can't be changed for organizations with restricted compliance settings.` Both messages explain why Claude didn't apply `!fast`.